Members of a chess club's volunteer committee are debating whether to add a chat coach to their website. One of them asks the developer what safety testing the underlying model went through. The developer, who built the prototype on Claude Haiku 4.5, has only his own trial conversations to show.

The document that answers the question is the Claude Haiku 4.5 system card, at https://www.anthropic.com/claude-haiku-4-5-system-card. It covers the safety evaluations of Claude Haiku 4.5 and the deployment decisions made for that model, so he can send the committee the link instead of summarizing from guesswork.

The similar-sounding system prompt is a different resource. The published system prompt is the one Claude Haiku 4.5 uses on claude.ai and the Claude apps, while the system card is the place for safety evaluations and deployment decisions.